To tell a caller whether another page exists and where it begins, an MCP list tool compares the total with the current offset plus the number of items returned. The Node/TypeScript guide in Anthropic's mcp-builder skill, which applies only to projects already using v1 of `@modelcontextprotocol/sdk`, returns `total`, `count`, `offset` and `items`, then reports the comparison as `has_more` and the next starting point as `next_offset`, left `undefined` on the last page.

```typescript
async function listItems(params: z.infer<typeof ListSchema>) {
  const data = await apiRequest(params.limit, params.offset);

  const response = {
    total: data.total,
    count: data.items.length,
    offset: params.offset,
    items: data.items,
    has_more: data.total > params.offset + data.items.length,
    next_offset: data.total > params.offset + data.items.length
      ? params.offset + data.items.length
      : undefined
  };

  return JSON.stringify(response, null, 2);
}
```